**What format does `organization_id` take in the Claude Enterprise Plugins API, and can I add it to a `DELETE` too?**

Use the organization UUID shown in claude.ai's settings, or the same ID in its `org_`-prefixed form. It goes in the query string of any `GET` endpoint to read a linked organization under the same parent:

```
GET /v1/organizations/plugins?organization_id={organization_id}
```

It won't work on a `DELETE` or any other write, since writes do not accept `organization_id`. Reading a linked organization takes a `read:org_audit` or `read:compliance_org_data` key created for all linked organizations.

Leave the parameter out and the key reads the organization it was created in. A key that has no organization of its own must pass it every time.